**Tool search is working. What are the first tuning steps?**

*Claude API agent covering Slack, GitHub and Jira. Right now only the search tool is loaded up front, and the system prompt says nothing about tools.*

Make two changes. First, find your 3–5 most frequently used tools and remove `defer_loading: true` from them. Non-deferred tools are loaded from the start instead of waiting for the tool search tool to find them. The rest of the catalog stays deferred.

Second, add a part to the system prompt that describes which categories of tools are available to search. For your three services, one sentence does it:

```text
You can search for tools to interact with Slack, GitHub, and Jira.
```

Update that sentence when you add a service, so that it keeps matching the catalog.